A developer runs a recipe app on the Claude API and wants a chart of tokens consumed and money spent. He starts with Anthropic's product analytics and finds counts of commits, sessions, and active users, which do not answer his question.

The two product analytics APIs have a different focus. The Claude Code Analytics API reports daily Claude Code productivity metrics per user, and the Claude Enterprise Analytics API reports engagement and adoption across Claude products, with cost report endpoints that are now legacy.

For token usage and cost data, the Usage and Cost Analytics API is the one to use. It serves both Claude Console organizations, like his, and Claude Enterprise organizations. A colleague doing the same job at a Claude Enterprise organization would choose the same API and could call it with an Analytics API key, which carries the `read:analytics` scope.